**`auto`, `dontAsk` and `bypassPermissions` in the `Shift+Tab` cycle**

The `Shift+Tab` cycle of permission modes in the Claude Code CLI treats three modes specially. `auto` is included when auto mode is available, and cycling to it switches without a confirmation prompt. `dontAsk` is never included; set it with `--permission-mode dontAsk`. `bypassPermissions` and `auto`, when enabled, occupy the last positions in that order, so a session with both enabled goes through `bypassPermissions` before it reaches `auto`.